`encrypted_content` is a field of the `compaction` block that might hold a value when a Claude API request carries the task budgets beta header, `task-budgets-2026-03-13`. That matters on message threads using threshold compaction (beta, the `compact_20260112` edit, which summarizes older context at a token threshold). A create request containing a block with such a value is served, but the API doesn't store it. Keep the header off any thread that uses the edit. Where task budgets are required, send the conversation without the `thread` field.